The `{"type": "agent", "id": ..., "version": ...}` object is the form of the `agent` parameter that pins a Claude Managed Agents session to one agent version. The `version` value is an integer. This Python SDK call, made through `client.beta`, pins to the version held on an agent object:

```python
session = client.beta.sessions.create(
    agent={"type": "agent", "id": agent.id, "version": agent.version},
    environment_id=environment_id,
)
```

Both `agents.create()` and `agents.update()` return `version` in their response, so it can be stored next to the agent ID.